**Partway through a conversation on the Claude API, my user uploads a third logo draft. How do I add it so Claude can weigh it against the two from the opening turn?**

Append a new `user` turn built just like the first one: a label, the `image` block, then the question. Claude has access to every image from earlier turns, so the two older drafts don't need to be repeated in the new turn's content. They stay in the conversation history that each request resends. In Python, with `image3_data` holding base64-encoded PNG data, the new turn is:

```python
new_turn = {
    "role": "user",
    "content": [
        {"type": "text", "text": "Image 3:"},
        {
            "type": "image",
            "source": {
                "type": "base64",
                "media_type": "image/png",
                "data": image3_data,
            },
        },
        {"type": "text", "text": "Is this similar to the first two?"},
    ],
}
```